**No Permission mode option in my Claude chat. What decides whether it asks before changing my Gmail?**

If your message box shows **Chat** and **Cowork** and you started the conversation in **Chat**, the missing option is expected: those conversations don't have **Permission mode**. Claude follows the Gmail connector's **Tool permissions** there.

To review them, go to claude.ai/customize/connectors/yours, select **Gmail**, and find **Tool permissions**. Tools that make changes start at **Needs approval**. **Always allow** lets Claude use a tool without asking, and **Blocked** turns it off.